Hundreds of hours were saved at the sales outreach company Clay by automating the collection of 10-K URLs, LinkedIn profile summaries and contact research covering podcasts, events and panels. The gathering was done by Claude together with Clay's research agent, Claygent. A separate internal use, which Anthropic's Clay case study labels feedback insights, had Claude categorizing and tagging feedback so that Clay could analyze its product.